**Developer API key versus Admin API key in Terraform**

A workspace-scoped Developer API key and an Admin API key cover separate ground in the Anthropic Terraform provider on the Claude API. The Developer key manages Claude Managed Agents resources and no organization resources. The Admin key is refused for Managed Agents resources but accepted for workspaces, workspace members, external keys, OpenTelemetry destinations and organization user data sources. Even within that list, use a token with the `org:admin` OAuth scope when changing workspace members, external keys or OpenTelemetry destinations.